**Activity log of the chief of staff agent's final run**

The activity log in the Claude Cookbook's chief of staff example is the running printout of which tools the Claude Agent SDK (Python) agent invokes. For the final `/budget-impact` demo, in a notebook configured for Claude Opus 5.5 (`claude-opus-5-5`), it recorded this order: two Glob calls, four Read calls, one delegation to a subagent printed as `Task()`, one Bash call with three more Read calls, and lastly one Write call that saved the report. The sequence describes that single recorded run.